Typical debugging time drops from hours to minutes when an agent analyzes the codebase and its dependencies, Anthropic claims in "Fix software bugs faster with Claude," published October 28, 2025. The agent in question is Claude Code, and the article gives two setup steps. Running `npm install -g @anthropic-ai/claude-code` installs the tool, and typing `claude` in the project launches it, after which the developer can start investigating.